A privileged header does not protect a memo once it is pasted somewhere outside the circle of people covered by privilege. Rather than add the header silently and help with the paste, Claude is directed to raise a flag and give the user three options: a privileged version kept to legal, a sanitized version suited to the broader channel, or both. These directions appear in the destination check of vendor-agreement-review, a skill in the anthropics/claude-for-legal commercial-legal plugin.